**Q: A colleague told me the CrowdStrike Falcon Foundry plugin for Claude goes all the way to deployment and testing, rather than stopping at generated starter code. Is that right?**

Your colleague is right. The CrowdStrike Falcon Foundry plugin contains ten specialized skills, and together they cover the full lifecycle of a Falcon Foundry app. That lifecycle begins with scaffolding, the creation of the app's initial structure, and continues through deployment and end-to-end testing. Every one of the ten skills also includes reference implementations drawn from CrowdStrike's open-source sample apps, so each skill carries CrowdStrike's own example code along with it.